A contractor maintaining a webinar company's Zoom listener knows that its credential dies after an hour. He wants to swap it shortly before that happens and move the live connection over to the new one.

The Zoom plugin's WebSocket guide, in Anthropic's knowledge-work-plugins repository, shows this as `refreshTokenIfNeeded()` in a `ZoomWebSocketClient` class. The method fetches a new token when none exists yet or when the clock is within a 5-minute buffer of expiry. It stores the new expiry time, and if a socket already exists it closes it and reconnects with the new token. Here `getAccessToken` is the guide's helper that requests a Server-to-Server OAuth token.

```javascript
async refreshTokenIfNeeded() {
  const now = Date.now();
  const bufferTime = 5 * 60 * 1000; // 5 minutes before expiry
  
  if (!this.tokenExpiry || now >= this.tokenExpiry - bufferTime) {
    const { accessToken, expiresIn } = await getAccessToken(
      this.accountId, this.clientId, this.clientSecret
    );
    this.accessToken = accessToken;
    this.tokenExpiry = now + (expiresIn * 1000);
    
    // Reconnect with new token
    if (this.ws) {
      this.ws.close();
      await this.connect();
    }
  }
}
```